# How to Branch a Session from an Earlier Message (Python Agent SDK)

Use this procedure when you want to retry a conversation from a point in its past. All options belong to `ClaudeAgentOptions` in the Python Agent SDK.

1. **Name the session.** Pass its session ID in `resume`.
2. **Pick the cut point.** Set `resume_session_at` to a message UUID. The conversation loads only up to and including that message. The option requires SDK 0.2.137 or later.
3. **Fork.** Add `fork_session=True`, which usually accompanies `resume_session_at`. The resumed conversation then gets a new session ID. With the default, `False`, it continues the original session.
4. **Guard the truncation, if you want a check.** Set `resume_drops_turn` to the UUID of the user prompt whose turn is being discarded. The CLI refuses the resume if the discarded range holds entries not attributable to that turn. This needs SDK 0.2.137 or later and Claude Code v2.1.223 or later, and the CLI bundled with those SDK versions meets the Claude Code requirement.

```python
from claude_agent_sdk import ClaudeAgentOptions


def branch_options(session_id, keep_through_uuid, dropped_prompt_uuid):
    return ClaudeAgentOptions(
        resume=session_id,
        fork_session=True,
        resume_session_at=keep_through_uuid,
        resume_drops_turn=dropped_prompt_uuid,
    )
```

If the session needs to be resumed on another host, configure `session_store`, which takes a `SessionStore` and mirrors session transcripts to an external backend. During resume materialization, each call to `session_store.load()` and `list_subkeys()` is limited by `load_timeout_ms`. That timeout applies per call, is measured in milliseconds, and defaults to `60000`.